Techpool is a plugin listed in the Claude marketplace that brings Techpool field service operations into Claude. Its listing names seven areas of work that it covers: missions, schedules, field work reports, timesheets, expenses, invoices and clients. Claude reaches these through the Techpool MCP connector, which is included with the plugin.